**Q: I'm following the Claude Academy course on Claude with Amazon Bedrock and lost track of the model string. What goes in `modelId`?**

The course's examples use Claude Haiku 4.5, and its Amazon Bedrock inference profile ID is `us.anthropic.claude-haiku-4-5-20251001-v1:0`. An inference profile routes your request to a region where the model is hosted. The course stores this ID in a Python variable named `model_id` and passes it as the `modelId` argument of the boto3 client's `converse` method:

```python
import boto3

client = boto3.client("bedrock-runtime", region_name="us-west-2")
model_id = "us.anthropic.claude-haiku-4-5-20251001-v1:0"
user_message = {"role": "user", "content": [{"text": "What's 1+1?"}]}

response = client.converse(
    modelId=model_id,
    messages=[user_message]
)
```

For another model, copy its inference profile ID from the "Cross-region inference" page of the AWS Bedrock console.